# Decision Guide: Keep, Share, Publish, or Provision a Claude Skill

On Claude Team and Enterprise plans, a skill (a package of specialized knowledge or a workflow for Claude) can reach other people in several ways. The choice depends on the audience and on who should control the skill.

| Your goal | What to do |
|---|---|
| Use it alone | Upload it and don't share it |
| Give it to particular colleagues or groups | Share it |
| Let anyone in the organization install it | Publish it |
| As an owner, supply it to all users | Provision it |

**Keep it to yourself.** Colleagues can't see a custom skill you upload until you share it. Admins can view its name and sharing status, though not its files.

**Share when you want to stay in control.** Sharing works in both chat and Cowork, and sharing with a group is limited to Enterprise plans. Recipients get view-only access: they can enable and use the skill but can't edit it. Your updates reach them automatically at next use. You can revoke someone's access whenever you like, and a person who leaves the organization loses access automatically.

**Publish when the whole organization should have it.** Publishing hands the skill to the organization's library, and the organization manages it from then on. An update means publishing again. That version goes through the same review, and users remain on the approved version until the update is approved.

**Provision if you're an owner.** Owners can upload skills for all users. These show up in members' Skills lists with a team indicator, and each member may toggle them on or off.